Thinking blocks are an exception in Claude prompt caching: they cannot be cached directly by marking them with `cache_control`, the parameter that sets a cache breakpoint. They can still end up in the cache alongside other content when they appear in previous assistant turns. Thinking blocks cached in that way do count as input tokens when they are read from the cache.